Hannah, an enterprise architect at a retail chain, sketches a plan in which each of eight departments runs its own entry point for Claude to reach internal systems, each with a separate hostname. The company has already registered one authorization-server audience address.

Her plan doesn't fit the limit in Claude Tag's federated agent access. An organization can register at most 5 addresses, and that total is shared: gateways (services you run between Claude and your internal systems) and authorization-server audience addresses are counted together. With one address in use, Hannah has room for four gateways.

She can redraw the plan around fewer hosts. A gateway sees a signed identity token on each request naming the agent, which is Claude's identity in one Slack channel, and decides what that agent may do, so one gateway can treat different departments' channels differently.